**Q: I've ported plenty of Python and would normally turn a type-keyed dispatch dict into a `switch`. What happened when the toml migration tried that?**

It cost one subclass and loosened another. In the run1-toml example of Anthropic's code-migration-kit-with-claude-code, Translation B, the scratch baseline port of toml 0.10.2's encoder, restructured the `dump_funcs` dispatch table into a `switch` in `dumpValue`. Translation A, the rulebook port, kept the table as a map that subclasses mutate, as in Python.

According to the difference report, the restructure forced B to delete `TomlNumpyEncoder` and weaken `TomlPreserveCommentEncoder` to duck typing, so any leaf object with a `dump` function is misclassified as a comment. The report ruled "rulebook right" and took those consequences as demonstrating that the table is structural, not stylistic.